The Scalable Capital plugin for Claude, listed in the Claude marketplace on claude.com, includes a group of tools concerned with portfolios and the user's account. Among them are the following:

```
get_account_profile
get_portfolio_overview
get_portfolio_holdings
get_portfolio_cash_breakdown
get_wealth_overview
get_transaction_details
list_accessible_portfolios
```

They relate to the plugin's stated purpose of letting users review their Scalable portfolios, holdings, cash and transactions through Claude after authorising the connection.